Rebuilding with a new bucket suits one version of a workspace save refusal, and escalating suits the other. In Enterprise Frontier Safeguards (beta) with customer-owned Amazon S3 storage, note which setting displays the error. If it's **Safety Case and Transcript storage**, your Anthropic account team is the next stop. If it's **Sealed Safety Data storage**, go back through **Connect storage** using a new bucket name that has a separate key and separate roles. This split applies when exactly one check failed and its message begins "Another organization's External Storage".